content-upgrades-and-newsletter-growth is a skill within the Email List Growth - Automations.app plugin for Claude. It grows an email list from traffic sources including search, blog posts, YouTube descriptions, resource hubs and evergreen content. Its method relies on two things: relevant content upgrades, and signup placements within those pages and descriptions.